A bootcamp instructor, Luis, is preparing a lesson on making Claude Code react automatically to events such as a tool call or a session start. He wants an authoritative reference to give students and an existing plugin they can study.

The feature he is teaching is hooks, the event-driven automation scripts of Claude Code. The hook-development skill in Anthropic's plugin-dev toolkit lists an external resource for each of his needs. For reference, it points to the official Claude Code hooks documentation at https://docs.claude.com/en/docs/claude-code/hooks. For examples, it names the security-guidance plugin in the marketplace.

Luis puts the documentation link on his reading list and assigns the security-guidance plugin as the example that students should read.